Three or more examples of content in a given context are what it takes for an inferred tone to reach Medium confidence in Tribe AI's Brand Voice plugin for Claude Cowork. With only one or two examples, or with tone extrapolated from similar contexts, the rating drops to Low. Reaching High needs two things together: explicit tone guidance for that context, and observed behavior that matches it. This is how the plugin's confidence scoring guide rates the Tone Matrix section of generated brand guidelines.